If a Claude Code user has configured screen reader mode in more than one way, a ranking decides which method counts. The `axScreenReader` value in the user settings file ranks lowest. An environment variable in the shell, `CLAUDE_AX_SCREEN_READER`, overrides that setting. At the top sits the command-line flag `--ax-screen-reader`, which takes precedence over the variable.